Feature controllers in the Zoom Windows Meeting SDK are singletons, meaning that one instance of each exists, and they are reached through `meetingService`. The Zoom plugin's architecture guide in anthropics/knowledge-work-plugins demonstrates this with the audio controller: two calls to `GetMeetingAudioController()` give back the same pointer. The guide draws the practical consequence that a controller can be fetched anywhere in the code, with no need to pass pointers around.

```cpp
// Always returns the SAME instance
IMeetingAudioController* ctrl1 = meetingService->GetMeetingAudioController();
IMeetingAudioController* ctrl2 = meetingService->GetMeetingAudioController();
// ctrl1 == ctrl2 (same pointer)
```